A sole-practitioner accountant already uses Claude during the working day and keeps leaving it to look up tax points elsewhere. She would like a research tool built for her profession that Claude can reach.

Revax is aimed at that kind of user. It is an AI tax research assistant for accountants and professional tax advisers, and it appears in the Claude marketplace as an MCP, the connection that gives Claude the tools of Revax's tax research platform. The intended audience is professional: people who, like her, advise on tax for a living.

To set it up, she opens the Revax page at https://claude.com/marketplace/plugins/revax and selects "Add to Claude", which opens in a new tab.